**Q: Which tools in the Sequence connector for Claude matter for revenue reporting?**

Reporting on revenue is one of the key features of the Sequence connector for Claude: it pulls invoiced revenue from Sequence to support reporting and analysis. The revenue tools include four by name. `getInvoicedRevenue` is named for invoiced revenue, `getRevenueJournal` and `listRevenueJournals` are named for revenue journals, and `getRevenueWaterfall` is named for the revenue waterfall. An analyst using the connector asks revenue questions in plain language, and Claude works with the Sequence data to answer them, instead of the analyst navigating dashboards and exports.